To join a Zoom Video SDK session, a Flutter app needs a session JWT token produced by its backend, and it needs `sessionName`, `userName` and the role type settled before the join. The app's SDK Key and Secret stay on the server. These requirements appear under "Confirm Required Credentials", the second check of the 5-minute preflight runbook for Video SDK Flutter in the partner-built Zoom plugin for Claude (anthropics/knowledge-work-plugins).